For its tax-bracket explainer, a personal-finance site reserved a fixed number of tokens for Claude's reasoning through `budget_tokens`. A move to Opus 4.8 turned every call into a 400.

The Claude API rejects `budget_tokens` on Claude Opus 5.6, Claude Sonnet 5.6, Claude Opus 5.5, Claude Opus 5, Fable 5/5.1/5.2, Opus 4.8, Opus 4.7 and Claude Haiku 5.5. Adaptive thinking replaces the fixed budget:

```json
"thinking": { "type": "adaptive" }
```

On Claude Haiku 5.5, the developer pairs adaptive thinking with `output_config.effort`, the setting that controls reasoning depth.

Older models still take `budget_tokens`, with one rule: the value must be smaller than `max_tokens`. When `budget_tokens` is equal to or greater than `max_tokens`, those models return a 400 as well, so the site's fallback to an older model needs that check.